**Repeated cache invalidation from tool result clearing**

A prompt cache that is invalidated again and again as ordinary tool results arrive can point to an interaction between async tools and context editing in the Claude Messages API. Results from async calls aren't cleared, and they can hold the prompt above the default `input_tokens` trigger. In that state, `clear_tool_uses_20250919` can remove an older ordinary result whenever a new one comes in, invalidating the cache on each occasion. To have the edit clear in bigger batches, set `clear_at_least`.